**Q: Fastest way to find a channel in Claude Tag admin settings? All I have is a link a coworker sent me.**

Paste the link into the search field on the **Channels** tab. Claude Tag's search accepts a channel link copied from Slack, so you don't need to look up the name. The same field matches channel names and channel IDs, which helps when a row displays only the raw ID. If you'd like to see one workspace's list, search for the workspace's name and its channels appear. The tab sits under **Claude's access** at `claude.ai/admin-settings/claude-tag`.